**Troubleshooting: data control changes on Anthropic-managed storage seem not to work**

These entries cover Claude Platform workspaces (the Claude API, set up in the Claude Console) that are eligible for Enterprise Frontier Safeguards (EFS, beta) but use Anthropic-managed storage. The features available to them are called Enterprise Data Controls: a customer-managed key and the option to turn off Anthropic Human Review.

**"I selected My organization a few minutes ago. Is Human Review off?"**
Possibly not yet. Where the Console shows **Who reviews flagged cases?**, the **My organization** option turns Anthropic Human Review off and the **Anthropic** option turns it on. Give any change up to 2 hours.

**"I attached my key, and nothing appears different."**
On a workspace already handling traffic, a customer-managed key (CMEK) can take as long as a day to become effective. The CMEK is an encryption key held in your own key management service. If you never attach one, Anthropic encrypts the data using an Anthropic-managed key.

**"Access Transparency is on, and the Activity Feed is empty."**
Two delays apply. Access Transparency, the Compliance API record of access by Anthropic personnel to data within its coverage, starts recording within 2 hours after it turns on. After that, an event shows up within 2 business days of the access that caused it.

**"With my key attached and Human Review off, is this Zero Data Retention?"**
No. Anthropic still stores the workspace's Sealed Safety Data (encrypted prompts, responses and model reasoning), so Enterprise Data Controls counts as neither ZDR nor EFS. EFS requires writing that data to storage you own.